Adding a new value to a tag and then applying that tag to several Claude Enterprise projects is work for the Admin API for project tags, a beta API. The Enterprise Admin API key doing it needs `write:project_tags`, which also removes tags from projects. Checking which tags exist, what values they list, and what each project is tagged with needs `read:project_tags`. Either scope acts organization-wide, so private projects are included.